A developer at a language school is building a Windows desktop app in C++ where tutors and students see each other on screen. She wants working code that shows how to get participants' video into her windows, and she would prefer not to read a whole documentation tree first.

Anthropic's knowledge-work-plugins GitHub repository includes a Zoom plugin under `partner-built/zoom-plugin`, a Claude plugin for planning, building and debugging Zoom integrations. Among its Video SDK files is a Windows example at `partner-built/zoom-plugin/skills/video-sdk/windows/examples/video-rendering.md`, titled "Video Rendering with Canvas API". It gives C++ code for subscribing to and displaying video with the Zoom Video SDK Canvas API, which lets the SDK render video directly to an application's window. The example covers the subscription flow, a rule about which callback to subscribe in, and a `VideoCanvasManager` class that handles self and remote video.